To keep Claude from looking through earlier conversations while on the legacy memory experience (still in place at a small number of Team and Enterprise organizations), open Settings > Your Claude. In the older Settings layout, the place to go is Settings > Capabilities instead. Find the Memory section there and turn off the toggle labeled "Search and reference chats".